**The `[max_tokens]` placeholder in the Claude Fable 5.1 long-output note**

`[max_tokens]` marks the spot in Anthropic's long-output note where the developer inserts the request's actual `max_tokens` value, for example 64,000. The note is appended to the user message on Claude Fable 5.1 requests for long deliverables at `xhigh` or `max` effort, and it opens by describing the shared limit and the cost of hitting it early:

```text
Everything produced in one reply, including any reasoning or drafting done before the reply, counts toward a single limit of about [max_tokens] tokens. If that limit is reached before the reply is finished, the person receives a cut-off response and has to start over.
```